A legal-hold tool must list the claude.ai chats of three named custodians, meaning the employees whose records are under hold. The developer wants the request itself to select those people.

In Claude Enterprise organizations, the Compliance API's List chats endpoint accepts 1–10 `user_ids[]` values, obtained from List organization users. This request covers one custodian with a Compliance Access Key:

```bash
curl --fail-with-body -sS -G \
  "https://api.anthropic.com/v1/compliance/apps/chats" \
  -H "x-api-key: $ANTHROPIC_COMPLIANCE_ACCESS_KEY" \
  -H "anthropic-version: 2026-10-21" \
  --data-urlencode "user_ids[]=user_01WxYzAbCdEfGhJkMnPqRsTu" \
  --data-urlencode "created_at.gte=2025-06-01T00:00:00Z" \
  --data-urlencode "limit=100"
```

User-filtered queries always sort by `created_at`, and passing `order_by=updated_at` returns a 400 error. Paging works in both directions, with `after_id` and `before_id`.